A build engineer named Hana likes the Code tab of the Claude Desktop app and wants a nightly script to call it and capture its output in a file. She also wants to block certain tools for a single session, as she does with flags in the terminal.

Desktop can't serve the script. It is interactive only, so the Claude Code CLI flags `--print` and `--output-format` have no Desktop equivalent. Scripting and automation belong in the CLI, and Hana's nightly job should call it there.

The tool limits are partly covered. Desktop has no per-session equivalent of `--allowedTools` and `--disallowedTools`, but permission rules in settings files still apply to Desktop sessions. Hana can put her rules in a settings file such as `~/.claude/settings.json`, which Desktop and the CLI share in local sessions.